Hana, a lecturer, uses an older MacBook that still runs macOS 12. Her copy of PowerPoint is up to date, so she expects to have Claude help with her lecture slides in the desktop app, the way a colleague with a newer Mac does.

The operating system is the obstacle. Claude for PowerPoint, the add-in that brings Claude into PowerPoint on Pro, Max, Team, and Enterprise plans, needs macOS 13.3 or later when it runs on a Mac, in addition to PowerPoint on Mac version 16.46 or later. A recent PowerPoint version does not satisfy the macOS requirement. On earlier versions of macOS, the route is PowerPoint on the web in a current browser, which is a supported platform for the add-in. Hana can work on her slides there with Claude while her laptop stays on macOS 12.